**Q: The user has typed "py" into a field called language. Where does that partial text go in an MCP autocomplete request?**

It goes in the `argument` parameter of the `completion/complete` request. The Model Context Protocol (MCP) schema version 2026-07-28 defines `argument` as a required object with two strings, both required: `name`, the name of the argument, and `value`, the value to use for completion matching. For your case:

```json
{
  "name": "language",
  "value": "py"
}
```

The field's name becomes `name`, and the typed text becomes `value`. Send this object under `params.argument`, next to the other required params: `ref`, which points at the prompt or resource template, and `_meta`.